A consultant preparing a briefing for a finance client needs an example of a fund administrator that adopted AI, including what it was built on and the reason given. Anthropic's customer case study on Alter Domus, titled "Driving Growth in Private Markets with Claude and Amazon Bedrock", supplies both. According to the study, the AI platform at Alter Domus is built on Claude and runs on Amazon Bedrock, and AWS is the listed partner. The company's rationale was direct: let Claude process more of the documentation so that its experts can spend more of the day on clients. Alter Domus administers private markets funds, and its more than 7,000 people spend much of their day on documents.